**Troubleshooting Claude's legacy memory**

These entries cover the legacy memory experience, which a small number of Claude Team and Enterprise organizations still use on the web, Claude Desktop and Claude Mobile. In it, Claude condenses your chats into a memory summary that is synthesized every 24 hours.

**I can't turn memory on.** The toggle is in Settings > Your Claude, or Settings > Capabilities in the older layout. Enterprise members can enable it individually only when an Owner has enabled it for the organization. Ask an Owner or Primary Owner to check "Generate memory from chat history" in Organization settings > Capabilities. That toggle is on by default, but once it is disabled, Claude stops using and generating memory for all users and nobody can restore it for themselves.

**Our owner disabled memory, yet Claude Tag still remembers things.** The organization toggle does not govern Claude products that have their own memory, such as Claude Tag and Claude Science.

**My monthly recap disappeared.** Turning memory off hides the recap too.

**Chats from while memory was paused are missing from my summary.** This is expected. "Pause memory" preserves what was already stored, but conversations held during the pause are not summarized when you switch memory back on.

**All my memories, including project ones, are gone.** "Reset memory" deletes everything permanently and cannot be undone. Claude starts from scratch when memory is re-enabled.

**I need Claude to know something before the daily synthesis runs.** Tell Claude in a chat what you want it to remember. It updates the memory summary on the spot, and the edit takes effect in your next conversation.